Prompts, tools, skills and subagents belong on an agent system map; sources, transforms, sinks and scheduling belong on a data pipeline map; core, plugins, hooks and events belong on a plugin/extension architecture map. These three groupings are example topics for code maps, interactive diagrams of nodes and connections, listed in `code-map.md` in Anthropic's Playground plugin (repository anthropics/claude-plugins-official).